The **Add key** button in claude.ai registers a Google Cloud KMS key as a Claude Enterprise organization's customer-managed encryption key (CMEK), and the addition can't be undone. It sits under **Encryption keys** on the Data and privacy page in **Organization settings**. After clicking it:

1. Enter a **Display name** and select **Google Cloud KMS**.
2. Select the checkbox confirming you have read the CMEK documentation, then click **Continue**.
3. Check that your key has the **Organization label** shown.
4. Paste the full resource name into **Key resource name** and click **Add**.